**Duplicate `tool_use_id` in an Inference hooks transcript: bug?**

It's expected with async tools, which let an application answer a tool call immediately and deliver the output after the conversation has moved on. Inference hooks (Claude Enterprise only) pass both the immediate answer and the late output to your AI security server as `tool_result` blocks. Several blocks can therefore share a `tool_use_id`, so keep all of them instead of overwriting by ID.

Review your text rules too. The API can insert short text for Claude, for example a header in a result or a prefix on every line of late output. A pattern anchored to the start of a line, or one spanning multiple lines, may then miss the output. Where possible, match inside a single line.